Replacement, as opposed to merging, happens in three cases of a Claude Managed Agents (beta) `agents.update()`. Normally a `multiagent_20261001` block sent to an agent that already has that type merges level by level. The exceptions are these:

- A `predefined_agents` list replaces the stored list.
- A member sent with a `type` other than the stored one, such as `disabled` to `enabled`, is replaced whole.
- A change of the `multiagent` block's own type replaces the whole block.